**Q: I use Google Sheets all day. Is there a Claude plugin for spreadsheet work, and who makes it?**

Yes. The Claude marketplace lists a plugin called Google Sheets Skills - Automations.app. It is made by Automations.app and filed under the Databases category. Its listing describes it as "12 Google Sheets skills for formulas, QUERY, lookups, cleanup, pivots, dashboards, forecasts, validation, imports, audits, and read-only Sheets API planning." The skills inside it are named for their jobs, such as google-sheets-data-cleaning and google-sheets-array-formulas. On the API side, the description speaks of read-only planning.